Suppose your Linked billing app (Claude Platform OAuth, beta) has to be live on a Friday. Starting on Thursday can be too late: publishing may require proof that the app's domain is yours, that proof is a DNS record, and a DNS change can take up to 48 hours. You don't have to wait for the publishing dialog box to get the record. Open the app's page in the Claude Console, find the checklist, and use **Prove your domain**, which sets the homepage and supplies the TXT record ahead of time.